Malik asked Claude Code to run his game's test suite, stepped away for coffee, and came back to find that nothing had run. A message about classifier charges was waiting at the prompt, saying his session isn't eligible.

Claude Code was waiting for him on purpose. In auto mode, a classifier checks actions such as shell commands before they run. When this notice appears at the Claude Code prompt, Claude Code pauses the action it was about to check until the user answers.

To get the tests going, Malik presses **Enter**. The paused action and the rest of the session then use Claude Code's own classifier requests, because the server's checks aren't reaching his session. Those requests are billed as token usage as before, unless the API has stopped accepting them.